**TLS inspection and the Claude for Government gateway fingerprint**

TLS inspection on an agency network changes the fingerprint that Claude Code asks users to trust when they connect to the Claude for Government gateway (early access). Users behind the inspection see the fingerprint of the certificate the inspection presents for the gateway's host. Administrators should get that fingerprint from the team that runs the inspection and publish it in addition to the one from their Anthropic representative. Each time the certificate a device sees changes, its user confirms the new fingerprint and signs in again.